**Q: History first or stream first? I want gap-free events from a Claude Managed Agents (beta) session across reconnects.**

Stream first. The approach is called the consolidation pattern, and it overlaps the live SSE stream with a history fetch:

1. Open `GET /v1/sessions/{id}/events/stream`.
2. Fetch `GET /v1/sessions/{id}/events` to cover whatever happened during the gap.
3. Process the history, then the live stream, dropping any event whose ID you have already handled.

The stream has no replay and carries only events emitted after it opens, which is why it must be open before the history is read. The overlap can hand you the same event twice, and deduplicating by event ID removes the repeat. Run these steps on every connect, including the first one.